Linked billing and workload authorization grants, both in beta, are unavailable on Claude Models on Google Cloud (Anthropic managed), the Claude API that Anthropic runs and you reach through a Google Cloud project. MCP tunnels are unavailable there too. A fourth unsupported feature, signing in with Claude (beta), comes with an alternative: create the app in an organization on the first-party Claude API.